The executor-advisor pattern is one of the two common multimodel patterns on Claude Platform. It defines two roles: the executor, a model that carries out the task, and the advisor, a model that the executor turns to for hard decisions. The handoff is an escalation, and what gets escalated is the difficult decision. As a multimodel strategy, the pattern pairs a lower-cost model with a frontier model so that most tokens are billed at the lower rate.